Marta produces podcasts from a spare bedroom and has just bought a second-hand Push controller. She keeps hitting small questions about how it works with Ableton Live, and she would like to type them into Claude and get answers drawn from Ableton's own material.

Ableton Knowledge, a plugin in the Claude marketplace made by Ableton, is built for this. Once added to Claude, it lets her ask questions about Ableton Live, Push, Move, Note, Cloud, Link and Max for Live, so both her controller and her recording software fall within its scope.

She should know its status before relying on it. The plugin's listing labels it experimental and says: "This is a prototype and not an official Ableton product." Ableton made it, yet the listing does not present it as one of the company's official products.